A real-estate developer's chatbot calls a tool that returns pictures of floor plans, and she needs to know which picture formats she can pass along to Claude. The Anthropic Messages API accepts four image types: `image/jpeg`, `image/png`, `image/gif` and `image/webp`. The Python Model Context Protocol (MCP) client tutorial (docs version 2026-07-28) records them in a constant near the top of `client.py`:

```python
# Image types the Messages API accepts.
SUPPORTED_IMAGE_TYPES = {"image/jpeg", "image/png", "image/gif", "image/webp"}
```

When an MCP tool result contains an image, the tutorial's client checks its MIME type against this set before sending it to Claude as an image block. A format outside the set becomes a text placeholder, so the model still knows something was there.